One or two sentences giving the file name are what the user gets in chat after the SRE agent finishes building a postmortem PDF in Anthropic's "Ship Your First Managed Agent" workshop. The report's content stays in the PDF, as the agent is told not to copy it into the conversation. That closing instruction is the last one in the postmortem-report skill.